**Design note: choice and anonymity in Claude's crisis support resources**

Claude may display a banner that offers crisis helplines and a digital safety plan tool. Three separate organizations are involved: Anthropic, the helplines, and Koko, the nonprofit that provides the safety plan. At each point, the person decides how far to go and what to reveal.

**The banner.** The resources exist to make help easier to get for someone who wants it. Whether to use them is up to the user, and nothing happens to the account as a result of that decision. A banner that does not feel relevant can be dismissed.

**The boundary with Anthropic.** Anthropic does not send conversations to helplines or to Koko. Neither one has any information about what a user discussed with Claude or any details about the user's account.

**The helpline.** A person can remain anonymous, because a name or other identifying details are not required. No special preparation is needed, and there is no script to follow. Nobody has to meet a threshold of "bad enough" before making contact, and feeling stressed, lonely, or worn down by a hard day is reason enough.

**The safety plan.** Koko builds free, anonymous mental health tools, and its safety plan follows that model. It requires no account, takes about five minutes, and guides the person one step at a time while leaving the contents up to them. Koko does not see Claude conversations or the Claude account. The plan is not a substitute for crisis support, so someone in crisis now should contact a helpline at claude.findahelpline.com, or emergency services if in immediate danger.